**Windows configuration locations for Claude Desktop on 3P**

On Windows, Claude Desktop on third-party (3P) has two registry locations for managed policy and one directory for local configuration:

```
Managed (machine): HKLM\SOFTWARE\Policies\Claude
Managed (user):    HKCU\SOFTWARE\Policies\Claude
Local (user):      %LOCALAPPDATA%\Claude-3p\configLibrary\
```

The machine hive and the user hive aren't merged. Once machine policy is present under the `HKLM` path, the app ignores the `HKCU` path entirely, so values split between the two hives don't combine into one configuration.